**Stopping a waiting loop or scheduled prompt in VS Code**

To end a waiting loop or a scheduled prompt while using Claude Code in VS Code, look for the stop button that each of them has. Claude Code 2.1.361 added these items and their buttons on January 6, 2027. They appear in the agent map, which is the view associated with `/tasks`.